**Enterprise Managed Auth: the sign-in check before launch**

Enterprise Managed Auth (EMA), which Claude calls auto-connect, lets organizations on Claude Team and Enterprise plans connect their users to a connector's MCP server without an OAuth consent screen for each user. Claude presents the connector's authorization server with an identity assertion, a signed JWT, and receives an access token. The first case to check before launch is the successful one: an assertion from a registered issuer should sign in the right user. The developer runs this check twice, once with `resource` present and once with it absent.